**Q: Hackathon starts Saturday. If I sign up for Claude Max tonight through the iPhone app, can I use the included API credits this weekend?**

Not this weekend. New subscribers can claim the included Claude API credits only after 7 days on an eligible plan, meaning Max, Ultra, or Team. The plan also has to be active and in good standing.

Buying on your iPhone isn't the obstacle. Plans purchased through Claude for iOS or Claude for Android are eligible. The claim itself is made on claude.ai in a web browser, so once the 7 days have passed, sign in there and link a Claude Console organization to your plan from the billing settings.